**Our traffic is a mix of trivial tasks and hard ones. Won't reminding the executor about the advisor cause pointless consults on the easy stuff?**

It can. With the beta advisor tool in the Claude API, the nudge (a user message reminding the executor model to consult the advisor model) raises the call rate, and trivially simple tasks can get pulled into a consult they don't need. Two adjustments are worth considering for a mixed workload.

First, delay the reminder. In Anthropic's example loop, the constant `NUDGE_TURN` sets the assistant turn before which it is inserted, with a default of 2. Raising it to 3 lets two-turn tasks finish before it fires.

Second, gate the nudge on a task-complexity signal that your application already computes, so it is sent only for harder tasks.